**Why a settings 404 says nothing about an organization's existence**

A caller of the Claude Compliance API cannot tell from a settings 404 whether an organization is real, and that is by design. An ID outside the key's coverage, a string that fails to be a valid UUID, and a parent organization without the settings endpoint enabled all produce an identical body. That body has type `not_found_error` and a message ending in "not found in this organization's hierarchy". The endpoint that behaves this way is `GET /v1/compliance/organizations/{organization_id}/settings`.